# Troubleshooting: deferring computer use and browser use toolsets with tool search

These entries apply to Claude API requests that combine the tool search tool (Claude 4.5 and later models) with `computer_toolset_20260801` or `browser_toolset_20260801`. A toolset is a single entry in `tools` that groups several member tools. Deferring a tool means keeping it out of Claude's context until a search discovers it.

## The request is rejected after I add `defer_loading` to the toolset entry

**Cause.** The flag is in the wrong place. For an ordinary tool, it belongs at the top level of the definition, beside `name`, `description` and `input_schema`:

```json
{
  "name": "search_files",
  "description": "Search through files in the workspace",
  "input_schema": {
    "type": "object",
    "properties": { "query": { "type": "string" } },
    "required": ["query"]
  },
  "defer_loading": true
}
```

The two toolsets don't follow that layout, and the API rejects a request with `defer_loading` at their entry level.

**Fix.** Delete the flag from the entry and set it for each member tool inside the entry's `configs` object.

## I want to defer some members and load the others up front

**Cause.** A toolset defers and expands as one unit, so a mixed setup isn't allowed.

**Fix.** Make `defer_loading` resolve to one value across all enabled members.

## One search brought in every member of the toolset

This is expected. Once Claude discovers a computer use or browser use toolset through search, all of its enabled members load together.

## An ordinary tool is in context before any search happens

**Cause.** Its definition has no `defer_loading`, and such tools load immediately.

**Fix.** Add `"defer_loading": true` as in the JSON above. The tool then enters context only when Claude finds it through tool search.